An ERP rule on Tres Finance may use only some of the filters and accounts available in the `upsertRule` input, and the rest are given placeholder values that differ by kind. A filter the rule does not use should be an empty array, as in this excerpt:

```json
"wallets": [],
"senders": [],
"recipients": [],
"platforms": [],
"tags": []
```

An account the rule does not assign should be null, for example `"fee": null`. This convention of empty arrays for filters and null for accounts is set by `tres-erp-rule-suggestions`, a skill in the TRES Finance plugin.